**Does a customer need to be unlinked before repeating approval?**

No unlinking is needed when the goal is to rerun the first-time approval, for example to collect a refresh token from a customer of a Linked billing (beta) app. The customer keeps their existing user profile and approves as before, which is what "approve again" means. Other situations, such as a changed operator service account for customers whose tokens the back end uses, call for a dedicated procedure that covers each case. That second route is named "link again."